**I've got a reviewer agent and a test-writing agent in Claude Managed Agents, and I'd love a third one to boss them around. What do I pass, and where?**

Pass a `multiagent` argument to `client.beta.agents.create` when you create that third agent, called the coordinator. In the Python SDK, with `reviewer` and `test_writer` holding the two agents you already created, the argument looks like this:

```python
multiagent={"type": "multiagent_20261001",
            "subagents": {"type": "enabled",
                          "predefined_agents": [reviewer.id, test_writer.id, {"type": "self"}],
                          "inline_agents": {"type": "disabled"}},
            "workflows": {"type": "enabled",
                          "predefined_agents": [reviewer.id],
                          "inline_agents": {"type": "disabled"}}},
```

The `subagents` block names who the coordinator can spawn in separate threads: both specialists plus a copy of itself. The `workflows` block names who workflow runs, which handle work with many pieces, can use. Managed Agents is in beta, and the SDK sets the `managed-agents-2026-04-01` header automatically on these calls.